**Q: What's actually on the session object that V2 hands back? I'm maintaining TypeScript Agent SDK 0.2.x code and want the full list.**

The object implements `SDKSession`, which has four members:

```typescript
interface SDKSession {
  readonly sessionId: string;
  send(message: string | SDKUserMessage): Promise<void>;
  stream(): AsyncGenerator<SDKMessage, void>;
  close(): void;
}
```

`sessionId` is a read-only string. `send()` accepts either a plain string or an `SDKUserMessage` and resolves with no value, so Claude's reply doesn't come from it. The reply comes from `stream()`, an async generator of `SDKMessage` values that you read with `for await`. `close()` shuts the session and returns nothing.

Both `unstable_v2_createSession` and `unstable_v2_resumeSession` return this type. It is part of the unsupported V2 session API, and TypeScript Agent SDK 0.3.142 removes the `SDKSession` type entirely.